An administrator at a property management firm is reviewing a flag on a maintenance-request agent built with Claude Managed Agents. The finding quotes a short piece of the agent's run, but he can't tell what led up to it. He wants to see what came before and after.

Risk detection, the Managed Agents feature that flags agents, shows its evidence as excerpts under **From the transcript** in each expanded finding. Those excerpts lead to the full record. To read the whole session, he opens one of the excerpts and clicks **Open session**.

With the complete session in front of him, he can read the flagged act in context. He then returns to the finding, where **What to do** recommends a fix.